**Which API calls can a customer's organization pay for?**

Two paths accept a request marked for the customer: `/v1/messages` (the Messages API) and `/v1/chat/completions` (OpenAI SDK compatibility). On the Messages API, a request that uses billable code execution is the exception. Work sent through Message Batches or Claude Managed Agents can't be charged to a customer, and Anthropic support takes requests for further endpoints. The marking goes in the request body:

```json
{
  "billing_policy": { "bill_to": "user_profile" }
}
```

Such a request also needs the beta header `user-profiles-billing-2026-10-01`. All of this is Linked billing, a beta feature of Claude Platform OAuth.